**Spotting a pending programmatic tool call in a Go response**

After sending a Claude API request in which a tool sets `AllowedCallers` (the `ToolParam` field for programmatic tool calling), your program has to find out whether that tool is waiting on a result. Walk `response.Content`, convert each block with `AsAny()`, and look at its type. In the Anthropic Go SDK the waiting call arrives as a `ToolUseBlock`.

```go
pending := 0
for _, block := range response.Content {
    if _, ok := block.AsAny().(anthropic.ToolUseBlock); ok {
        pending++
    }
}
```